**Which plugin-dev skill fits the task?**

Anthropic's plugin-dev toolkit offers seven skills for building Claude Code plugins. The task in front of you indicates which one applies.

**You are starting a plugin, organizing components or configuring the manifest.** Use plugin-structure. It describes the standard directory structure and auto-discovery, the `plugin.json` manifest format and its fields, file naming conventions, usage of `${CLAUDE_PLUGIN_ROOT}`, and the organization of commands, agents, skills and hooks.

**The plugin must automate on events, validate operations or enforce policies.** Turn to hook-development. It recommends prompt-based hooks, in which an LLM makes the decision, and covers command hooks for validation that should be deterministic. Output formats, JSON schemas, security best practices, input validation and portable paths through `${CLAUDE_PLUGIN_ROOT}` are included.

**The plugin needs an external service, API, database or tool.** The skill for this is mcp-integration, which works through Model Context Protocol (MCP) servers. It compares configuration in `.mcp.json` with configuration in `plugin.json`, and it explains environment variable expansion, MCP tool naming and usage in commands and agents, authentication (OAuth, tokens, env vars), integration patterns and performance optimization.

**The plugin should be configurable.** Consult plugin-settings for patterns that use `.claude/plugin-name.local.md` files.

**You want a slash command.** Frontmatter and arguments are handled in command-development.

**You want an autonomous agent.** Choose agent-development, which covers AI-assisted generation.

**You are writing a skill.** Progressive disclosure and strong triggers are taught in skill-development.